Attaching a customer-managed key (CMEK), your own key that Anthropic uses to encrypt a workspace's data, is a permanent action. You can't detach the key, and you can't swap in a different one. Rotating the key material within the same key is supported. On Claude Platform two more consequences follow: the workspace can't switch to **Legacy ZDR**, and using a different key means creating a new workspace.